Moving an engineer from one workspace to another through the Admin API takes requests that, by default, an API key cannot send. A Claude Console organization treats them as sensitive actions, requests that change access and so call for an `org:admin` access token. The engineer joins the new workspace through `POST /v1/organizations/workspaces/{workspace_id}/members` and leaves the old one through `DELETE /v1/organizations/workspaces/{workspace_id}/members/{user_id}`. Adjusting the role within a workspace follows the same rule and uses `POST /v1/organizations/workspaces/{workspace_id}/members/{user_id}`.